Removing a claude.ai chat, file, or project through Anthropic's Compliance API takes a scope of its own. The scope for retrieving such content, `read:compliance_user_data`, is not the one that deletion uses. An integration that both fetches and removes claude.ai content therefore involves two scopes. For the removal step, it needs a Compliance Access Key, created in claude.ai, with `delete:compliance_user_data`.